**sec-default and an organization's plugins at `plugin.register`**

Claude Code's built-in sec-default mod continues certain plugins past the user tier (a person's mods) at registration: one whose id managed settings turn on in `enabledPlugins` or list in `prependPlugins` or `appendPlugins`, or one marked `requiredByOrganization`. A person's mod cannot refuse or narrow it, while the organization's prepended and appended mods still judge it. A namesake under the organization's id only escapes the person's own judges, and `allowManagedModsOnly` still keeps out its module. Plugins in `prepend`, `append` and `builtin` always pass. A refusal refuses the whole plugin.